**How the Brand Voice guideline template records certainty and doubt**

Brand Voice is Tribe AI's plugin for Claude Cowork, published in Anthropic's knowledge-work-plugins repository. Its guideline-generation skill includes a markdown template for brand voice guidelines. Several parts near the end of that template describe how well supported the guidelines are and what remains undecided.

The first is a table headed "Confidence Scores". It has five rows: Voice Attributes, Messaging Framework, Tone Matrix, Terminology and Language Patterns. Each row gets a rating of High, Medium or Low, a basis explaining why, and a count of the sources behind it.

A second table, "Appendix: Sources", describes the materials themselves. Every numbered entry gives a title, the platform it came from, a type such as AUTHORITATIVE or OPERATIONAL, a date, the key sections used, and its own High, Medium or Low confidence. Confidence therefore appears at two levels, once for areas of the guidelines and once for individual materials.

Ambiguities go under "Open Questions for Team Discussion", which has three tiers. High Priority questions block guideline completion, Medium Priority questions improve quality, and Low Priority questions are nice to have. All three tiers share one format:

```markdown
1. **[Question Title]**
   - What was found: [description of ambiguity]
   - Agent recommendation: [suggested resolution]
   - Need from you: [specific decision]
```

The middle line is mandatory. According to the template's usage notes, every open question must include an agent recommendation, so the team receives a suggested resolution alongside the decision it is asked to make.